# Troubleshooting: a Claude Code plugin has no `node_modules`

**Symptom.** The plugin loads, but a hook or MCP server that needs an npm or Bun package doesn't work, and the plugin's directory has no `node_modules`. Claude Code normally installs these packages when it copies a plugin into its cache. The causes below explain a skipped or failed install.

**The plugin loads in place.** A plugin listed by a relative path in a marketplace you added from a local path isn't copied, and Claude Code doesn't install dependencies into its source directory. Install them there yourself, or from a hook into `${CLAUDE_PLUGIN_DATA}`, the plugin's persistent directory.

**The lockfile isn't supported.**

| Lockfile found | Fix |
| :- | :- |
| `bun.lockb` | Ship a text `bun.lock` or an npm lockfile |
| `yarn.lock` or `pnpm-lock.yaml` | Replace it with an npm lockfile |
| npm lockfile whose `lockfileVersion` isn't `2` or `3` | Regenerate it with npm 7 or later |
| `bun.lock` with `lockfileVersion` above `2` | Ship one at `2` or lower, or an npm lockfile |

**The two files disagree.** The install takes exactly the versions pinned in the lockfile and is skipped when `package.json` lists different dependencies than the lockfile does.

**Overrides or patches are set.** npm `overrides` in `package.json` rules out an install from an npm lockfile. Bun `patchedDependencies` rules out an install from `bun.lock`.

**The install relies on the plugin's config files.** npm and Bun run in a separate folder containing only a copy of the checked dependency list, so the plugin's `.npmrc`, `.env`, and `bunfig.toml` aren't read. Claude Code moves `node_modules` into the plugin only when the install succeeds.

**The install ran too long.** After 60 seconds, Claude Code stops it and counts it as failed.